# Reference: organization list endpoints and what they return

Several `GET` endpoints under `/v1/organizations` in the beta Claude API return lists, and most of those below put recent entries first, each by its own measure of recency.

| Path after `/v1/organizations/` | Contents | Order |
|---|---|---|
| `connectors` | The organization's Connectors | Most recently added first |
| `connector_requests` | Connector Requests for directory connectors | Most recently requested first |
| `connector_requests/{directory_connector_id}/requesters` | Members who asked for one directory connector, one entry per request | Newest first |
| `connector_request_blocks` | Connector Request Blocks, which stop members from asking for a connector | Most recently set first |
| `telemetry_destinations` | OpenTelemetry destinations, optionally only those covering given workspaces | Newest first |

Destinations enter the last list through `POST /v1/organizations/telemetry_destinations`, which registers one for the organization.

Two other lists report on access and learning. `GET /v1/organizations/connectors/{connector_id}/rbac_roles` shows what each of the organization's RBAC Roles grants for a single Connector. `GET /v1/organizations/academy/enrollments` returns the Academy Enrollments of the organization's members, and each enrollment describes one member's progress in one Claude Academy course.

Single records are fetched by adding an identifier, and the identifier's name depends on the resource. A Connector is retrieved at `connectors/{connector_id}`. A Connector Request is retrieved at `connector_requests/{directory_connector_id}`, and a Connector Request Block at `connector_request_blocks/{directory_connector_id}`.